# Design note: how Claude Code upgrades interact with the prompt cache

**The constraint.** Claude Code places the system prompt, which holds core instructions and tool definitions, at the very start of each API request. Prompt caching matches that start (the prefix) exactly, so a different system prompt invalidates everything behind it. A new Claude Code version typically updates the system prompt or tool definitions. As a result, the first conversation you start after upgrading builds its cache from the top.

**Upgrades wait for a launch.** Auto-update fetches new versions in the background but applies them at the next launch and never in the middle of a session. The cache cost therefore shows up at a predictable moment, as an uncached first turn after a restart. Anyone who wants to decide when upgrades apply can set `DISABLE_AUTOUPDATER=1`.

**Older conversations keep their prompt.** Resuming a conversation that began before the upgrade follows a different rule. By default, the resumed conversation retains the system prompt it started with, so its history still sits behind the same prompt. The same default holds when you resume with different `--append-system-prompt` text. In both situations the changed prompt takes effect once the conversation is compacted or when you begin a new conversation. This is a default rather than a universal rule: there are cases involving system prompt flags where Claude Code rebuilds the prompt on every request instead.

**What a resume can reuse.** An unchanged system prompt does not guarantee a cache hit. On resume, the next request reads from the cache whatever portion of its prefix is unchanged and has not outlived the cache lifetime. A session resumed after that lifetime has passed has no cached prefix left to read.